`instructions`, the MCP server string that lands in Claude's system prompt, is set when the server object is created. The `build-mcp-server` skill's server-capabilities reference passes it in TypeScript through the second argument of the `McpServer` constructor:

```typescript
const server = new McpServer(
  { name: "my-server", version: "1.0.0" },
  { instructions: "Always call search_items before get_item — IDs aren't guessable." },
);
```

The Python equivalent is a keyword argument, as in `FastMCP("my-server", instructions="...")`. The server declares the feature implicitly, the client has nothing to support, and it always works.